A graduate student browses anthropic.com, Anthropic's main website, between seminars. She has scrolled through the top navigation twice looking for where to say how her data may be shared, and she has found nothing there.

The control sits at the bottom of the page. In the footer of anthropic.com, she clicks "Terms and policies > Privacy choices". That is how a visitor to the main website controls how and when their personal data is shared or used.

One limit applies: Necessary cookies, which provide basic functions such as authentication, site preferences and security, cannot be refused. Anthropic's Analytics and Marketing cookies, by contrast, are not necessary to deliver its Services. On claude.ai the route is a different one, "Settings > Help > Your privacy choices" in the overflow menu.